**Q: Server tool calls and my own tool calls both appear ahead of the `fallback` block in a streamed turn. Same treatment on replay?**

They differ. After a mid-stream refusal under the Claude API's server-side fallback beta, the `fallback` block marks where another model took over. For blocks before the last one:

| Block | Next turn |
| --- | --- |
| `server_tool_use` with a result | Keep both |
| `server_tool_use` without a result | Drop |
| `tool_use` | Drop, and send no `tool_result` for it |
| `thinking`, `redacted_thinking`, `connector_text` | Drop |

A server tool call survives as long as its result is there, while a client `tool_use` in that position is always removed. Keep `text` blocks, the `fallback` block in its position, and everything after it. If the request enables Resumable Messages, different rules decide which blocks stay in `content`.